**Where a fetchable URL may come from: `url_sources` on a Bedrock agent**

The Anthropic Terraform provider, which is in public beta, includes a data source named `anthropic_beta_bedrock_agent`. It retrieves a Managed Agents agent on Amazon Bedrock. The read-only block `tools.agent_toolset_20260401.configs.web_fetch.url_sources` describes which origins supply URLs that the `web_fetch` tool may fetch. Two of those origins are `server_tool_results` and `user_input`.

The `server_tool_results` attribute states which of the `web_search` and `web_fetch` tools' results contribute URLs. It has four variants: `all`, `none`, `except` and `only`. The last two each carry a `tools` list, and the lists have opposite meanings. Under `except`, the list names the tools whose results do not contribute. Under `only`, it names the tools whose results do contribute.

Both lists follow the same size rule: between 1 and 128 entries, each with a different name. An empty list is rejected in either place, and each case has a substitute. To leave out no tool's results, "all" takes the place of an empty `except` list. To allow no tool's results, "none" takes the place of an empty `only` list.

Every entry in either list has a `name` string holding the name of the tool. Names are compared exactly, so upper and lower case letters count as different characters.

The `user_input` attribute is simpler. It says whether URLs in the text of user messages may be fetched, and it offers just two read-only variants, `all` and `none`. It has no `except` or `only` variant and therefore no tool list.